Seeing `not_attested` beside `oauth_conditional_access` in claude.ai Security posture means that no person's attestation, or recorded statement about the control, is currently in effect. An automatic check cannot supply the result instead, because Anthropic is unable to read this kind of setting, which may be kept in the console of another vendor. Security posture classifies a control that relies on a person in this way as a manual control.